Whether the retirement of the settings scope touches a Claude Compliance API integration depends on what else its Compliance Access Key holds. With `read:compliance_org_data` already present, nothing changes. Holding only the retired scope means each request to `GET /v1/compliance/organizations/{organization_id}/settings` is rejected, and the existing key cannot be amended. Make a new key with `read:compliance_org_data`, switch the integration over, and remove the old key last. The telltale text in the 403 is `Got: ['read:compliance_org_settings']`.